**New to this. Is there a quick way to tell whether Claude can get to a link in our Slack channel, without chasing down the admin?**

Ask Claude itself. With Claude Tag, which is Claude working in your Slack workspace, the fastest check is to paste the link and then send a message in that channel like this:

```text
@Claude can you read the doc I just linked?
```

You get either a yes or "that site isn't allowed here." The answer applies to that channel: link access depends on whether the admin allowed the site for it, or, for a file behind your own login, on whether you've let Claude use your connectors.